**Writing, scheduling, and publishing across six social platforms**

Writing, scheduling, and publishing are the three jobs, and tweets, threads, and posts are the three kinds of content, that one social media scheduler on Claude's marketplace says it handles. The networks it reaches are X (Twitter), LinkedIn, Substack, Threads, Bluesky, and Mastodon. By its own listing's account, top creators and brands use it for this work. The product making the claim is Typefully.